# How to set up a workload authorization grant with Python and cURL

A workload authorization grant (WAG) lets an agent in Claude Managed Agents call an OAuth-protected MCP server under its own identity. The feature is in beta on the Claude API, and your organization needs to have requested access. Setup has five steps.

**1. Create a vault.** A vault holds credentials for sessions. With the Python SDK, where `client` is your API client:

```python
vault = client.beta.vaults.create(display_name="Service accounts")
print(vault.id)
```

**2. Add a `wag` credential.** Put your vault ID in the path, and substitute your server's URL and scopes. This request takes its bearer token from `ant` CLI sign-in, and any other supported credential works in the same header.

```bash
curl --fail-with-body -sS \
  https://api.anthropic.com/v1/vaults/vlt_011CZkZDLs7fYzm1hXNPeRjv/credentials \
  -H "Authorization: Bearer $(ant auth print-credentials --access-token)" \
  -H "anthropic-version: 2026-10-21" \
  -H "anthropic-beta: managed-agents-2026-04-01" \
  -H "content-type: application/json" \
  -d '{
    "display_name": "Tickets",
    "auth": {
      "type": "wag",
      "mcp_server_url": "https://mcp.example.com/mcp",
      "scope": "tickets:read"
    }
  }'
```

**3. Copy the issuer URL.** Find `issuer` inside the response's `auth` object. It looks like `https://identity.anthropic.com/issuers/iss_abcdefghijklmnopqrstuv` and stands for your organization in every grant that Anthropic signs. Don't expect it to load in a browser. Any further `wag` credential you create returns the same value.

**4. Register the issuer.** The MCP server's authorization server needs the full URL, and your agents need to be given access there. The place to do this varies by server, so search its documentation or admin settings for how it accepts workload authorization grants.

**5. Start a session with the vault.** Reference the vault when you create the session, exactly as you would any other vault.